**Q: Python developer here. Does Anthropic have a practical course where I'd actually build something with MCP?**

Yes. Introduction to Model Context Protocol is a Claude Academy course in which you build MCP servers and clients, and it uses the Python SDK, so it matches your language. It covers both sides of the protocol, since you build servers as well as clients.

MCP, the Model Context Protocol, is for connecting Claude to outside services and data without defining and running every tool yourself. The Claude Academy course on tool use with the Messages API points to this MCP course as the place to go next when that is your need.